It is launch week for an event-ticketing assistant on Claude Fable 5.2, and chats die with a 400 error whenever the code adds a refund tool mid-conversation. The proper fix is days away.

The error comes from the prefix check: on Claude Fable 5.2 and Claude Mythos 5.2, changing `system`, `tools`, or an earlier message invalidates later thinking blocks. A beta setting lets the request continue by dropping the affected blocks. The developer sends the `thinking-binding-controls-2026-08-01` beta header and sets `thinking.block_binding.prefix_mismatch_behavior`:

```json
{
  "thinking": {
    "block_binding": {
      "prefix_mismatch_behavior": "drop_block"
    }
  }
}
```

Each dropped block then appears in a top-level `input_transformations` array in the response, which shows which chats are still affected. `"drop_block"` is a stopgap for the time it takes to fix the edit, because dropping blocks can raise output tokens.